Results for parallel tool calls on the Claude API normally go back in a single user message, yet one case allows blocks to arrive afterward. Picture a turn with two calls, one of them to a slow custom tool that has not finished. The first `tool_result` block of each call still shares that one user message. Subsequent blocks from the running call are placed in messages further along the conversation. This arrangement belongs to async tools, an optional feature for slow custom tools.